A school department head looks at her to-do list and can't decide what to hand to Claude first. It holds three items: rethink the grading philosophy, word a tricky note to a colleague, and compile the Monday staff bulletin from emails, calendar entries and shared documents.

The bulletin is the best match for Claude Cowork, the mode in the Claude desktop app for delegating whole tasks to Claude. Good candidates for Cowork are tasks where the value is in the doing, not just the thinking. Typical signs are work that spans multiple tools, ends in a deliverable otherwise assembled by hand, or recurs every week. The bulletin shows all three.

She connects her email, calendar and drive, points Cowork at a folder and describes the bulletin. The other two items suit Chat, Claude's turn-by-turn mode for thinking through problems and for drafting and refining.